**I put an API key's ID in `actor_ids[]` and the token count is far lower than I expected. Why?**

The `actor_ids[]` filter on the Claude API's beta `GET /v1/organizations/analytics/usage` endpoint selects by the identity that usage is attributed to. It takes tagged IDs: `user_...`, `svac_...` for a service account, or `apikey_...`. An `apikey_` entry there matches only usage attributed to the key itself. Requests made on that key but attributed to a user or service account are excluded, which can explain a low count.

For every request the key authenticated, use the `api_key_ids[]` filter:

```
actor_ids[]=apikey_...     usage attributed to the key itself
api_key_ids[]=apikey_...   every request the key authenticated
```

To break usage out per identity, add `group_by[]=actor`.